**The internal organization in Enterprise Frontier Safeguards**

A company that serves Claude to its own customers may also have engineers and analysts who use Claude every day. When such a company offers Enterprise Frontier Safeguards (EFS) to its customers, its staff's own use of Claude lives in a separate organization, called the internal organization. That organization can get EFS under the same EFS terms, which puts employee prompts under the safeguards that already cover customer prompts.

This route has a specific audience. It exists for companies that serve Claude to customers. A company that only uses Claude itself, with no customers to serve, follows the standard EFS setup on Claude Platform.

EFS is in beta. It is available under the company's agreement with Anthropic, such as the Internal use only terms, the Commercial Terms of Service, and the Service Specific Terms.

The internal organization is connected to the customer-facing one by a link, and making that link takes specific permissions. The person who does it must be an admin of the organization that carries customers' traffic and of every organization linked to it. Someone who administers only the internal organization cannot make the link, even when customers already have EFS. That person asks a colleague who is an admin of both organizations to do the linking, and afterward can set up EFS personally in the Claude Console.